**`stop_details` and `stop_reason` both need a look**

`stop_details` (Java, PHP: `stopDetails`; C#, Go: `StopDetails`) and `stop_reason` (Java, PHP: `stopReason`; C#, Go: `StopReason`) are the fields that reveal a refused turn on a `session.status_idle` event in Claude Managed Agents (beta). If either has the type `refusal`, treat the turn as refused. Be aware that a refusal that gives no details can resemble an ordinary end of turn. In a Python loop over a session's event stream:

```python
for event in stream:
    if event.type == "session.status_idle":
        refused = any(
            field and field.type == "refusal"
            for field in (event.stop_details, event.stop_reason)
        )
```